**Tunnel hostname in the Issuer box?**

*Claude can't reach anything internal, so I assume Issuer in Tunnel OAuth configuration (Claude Enterprise MCP tunnel) has to be rewritten to our route's tunnel hostname. Correct?*

No rewrite is needed. In the Tunnel OAuth configuration connector setting, **Issuer** takes the `https://` issuer identifier that your authorization server puts in its metadata and its tokens. An internal value such as `https://sso.example.corp:8443` is valid there.

Reachability doesn't matter for this field, because Claude never opens a connection to the issuer address. It uses the value for validation. Changing `issuer` to a tunnel hostname belongs to the other method, split metadata, in which you edit the published metadata documents. With the connector setting, look up the identifier in the server's metadata and enter it.